Code written for earlier Claude models may set thinking by hand with `budget_tokens`, a mode known as extended thinking. Claude Opus 5.6 works another way. It chooses the amount of thinking itself, and this behavior is always on. The developer's lever is the effort parameter, which starts at `medium` on the Claude API when no value is given. The name for this model-driven mode, steered by effort rather than by a manual budget, is adaptive thinking.